Claude for PowerPoint fails to deploy from the Integrated apps page of the Microsoft 365 Admin Center when the admin's role is activated through Microsoft Entra Privileged Identity Management (PIM), because that page does not recognize roles activated this way. Microsoft tracks this known issue under ID 11126536. As a workaround, deploy from an admin account that has the required role assigned as permanently active rather than PIM-eligible. Individual users can still install the add-in themselves.